A log router at a publishing house sends every login event and every personal settings event to a queue labeled "account." The developer then notices settings entries in that queue that name an organization.

The Compliance API Activity Feed draws the line more narrowly. Account-level activities belong to a member's account, have a `null` `organization_id`, and are recorded only for members on domains the parent organization has verified. Two cases need care.

First, SSO sign-in activities, the `sso_login_*` types, are absent from the account-level list. The sign-ins it does include are `magic_link_login_succeeded` and `social_login_succeeded`.

Second, `claude_user_settings_updated` comes in two forms. When the entry carries an `organization_id`, it belongs to that organization and the account-level rules do not cover it. The router should check that field before choosing a queue for this type.